**Telling Claude Tag identifiers apart by prefix**

A prefix shows which kind of identifier a value is when the beta Anthropic Terraform provider reports where a Claude Tag setting comes from. Values starting with `slch_` belong to `slack_channel_id` at the channel or parent channel level, and values starting with `slws_` belong to `slack_workspace_id` at the workspace level. Slack's own identifiers form the second kind: `channel_id` begins with `C` or `G` (`C0456EFGH`) and `workspace_id` begins with `T` (`T0123ABCD`), both nested in `slack_grid_channel.slack`. All of them are part of the `sources` schema of `anthropic_beta_claude_tag_slack_channel`.